**Q: I just saved a new hookify rule in the middle of working. My understanding is that I can keep going without restarting anything. Correct?**

Correct. Rules for the hookify plugin take effect immediately, on the next tool use, and no restart is needed. The reason is that the hookify hooks are already loaded and read your rule files, the `.claude/hookify.*.local.md` files, dynamically. You can confirm this by triggering the rule right away. If the rule you saved watches for `rm -rf`, for instance, ask Claude to run `rm -rf /tmp/test`, and you should see the rule's warning.